**Two JWT sources to close off in an agent sandbox**

A customer's OAuth access token in Linked billing (Claude Platform OAuth, a Beta Service) limits sandboxed code to billing that one customer. That limit means little if the code can pose as your app or as one of your service accounts, which becomes possible once it gets a JWT matching your app's client authentication or one of your federation rules. Two things must therefore be absent from the sandbox that holds the customer's token: access to a cloud metadata server, and a mounted identity token.